**Creating, reading, updating and archiving agents in Anthropic's beta API**

Six operations for working with agents appear in Anthropic's beta API reference. Making a new agent is `POST /anthropic/v1/agents` (Create Agent), and seeing existing ones is `GET /anthropic/v1/agents` (List Agents). Fetching one agent uses `GET /anthropic/v1/agents/{agent_id}` (Get Agent), while changing it uses `POST /anthropic/v1/agents/{agent_id}` (Update Agent). An agent is archived with `POST /anthropic/v1/agents/{agent_id}/archive` (Archive Agent). Its versions are read with `GET /anthropic/v1/agents/{agent_id}/versions` (List Agent Versions).